**New here. What is "External Storage" in Anthropic's webhook event names, and what do I need in order to subscribe?**

External Storage is the Admin API's name for a bucket that you use as customer-owned storage. Organization webhooks (beta on the Claude API, header `webhooks-2026-10-07`) report on those buckets with two events:

- `external_storage.failed`: a bucket fails Anthropic's daily check.
- `external_storage.recovered`: after Anthropic has sent the failure event, the bucket passes a check again.

To receive them, your organization must have organization webhooks turned on. The first matching case applies: an organization with HIPAA readiness enabled can't use them; one that can use customer-managed encryption keys already has them; any other, including one with only customer-owned storage, requests access from its Anthropic account team.